Tomás, an account executive at an industrial equipment supplier, retypes nearly the same introductory message a dozen times a week and tracks his follow-ups on sticky notes. Before changing his habits, he wants to see whether a sales plugin for Claude covers both the messages and the to-do items.

The marketplace listing for Seamless, a plugin for B2B prospecting, outreach and campaign management according to its description, names tools in both areas. Email drafts have `create_email_draft` and `get_email_draft`. Templates have `create_template` and `delete_template`. Tasks come with three tools: `create_task`, `delete_task` and `execute_task_action`.

Reading the names against his week, `create_template` corresponds to the message he keeps retyping, `create_email_draft` and `get_email_draft` to the individual emails, and `create_task` to the sticky notes. The Seamless listing on claude.com carries an "Add to Claude" link for adding the plugin.